Two developers of a vineyard harvest-scheduling tool disagree. One says that after their admin allowed API keys to make sensitive Admin API requests, any key can do everything. The other has watched their Console Admin API key fail to create a telemetry destination.

The second developer is right. A personal key or service account key is linked to an account, while a Console Admin API key doesn't belong to a user or service account. For that reason, **Allow API keys to perform sensitive actions** leaves a Console Admin API key unable to set a workspace's External Storage or human review, send the `data_controls` requests, or add, change, or delete an OpenTelemetry destination or change which workspaces it covers.

Those requests call for an access token. A tool that takes only an API key can use a personal key or service account key that's scoped to the organization.